**A status line for the tool that is running**

Tomás is building a terminal front end for a data-cleaning agent with the TypeScript Agent SDK. His users stare at a blank screen while a step runs, so he started his own timer for each step. The SDK gives him this information in `SDKToolProgressMessage`, which has `type: "tool_progress"` and is emitted periodically while a tool executes.

Every such message includes `tool_use_id`, `tool_name`, `parent_tool_use_id` (a string or `null`), `elapsed_time_seconds`, `uuid` and `session_id`. Four fields are optional: `task_id`, `heartbeat`, `subagent_type` and `subagent_retry`. The last three need Agent SDK v0.3.214 or later. Tomás drops his timer and prints the reported values:

```typescript
import { query } from "@anthropic-ai/claude-agent-sdk";

for await (const message of query({ prompt: "Clean the CSV files in this folder" })) {
  if (message.type === "tool_progress") {
    console.log(`${message.tool_name}: ${message.elapsed_time_seconds}s`);
  }
}
```